**Q: We have several organizations under one parent. If I enable the Compliance API just in the one that runs Claude Desktop, the others aren't affected, correct?**

That's not correct. The **Compliance API** switch, found under **Organization settings > API**, is turned on from your Claude Desktop deployment's organization, but its effect is wider: Compliance API recording starts in every organization that shares the same parent organization. Before the Primary Owner turns it on, review what the Compliance API captures in each of those other organizations. If you only need events such as invitations, role changes, and group changes, an Owner or Primary Owner can export audit logs without the switch, though that file omits some changes, such as saves of the Claude Desktop configuration.